# Decision Guide: How Skills and Plugins Circulate in a Claude Cowork Organization

In Claude Cowork, a skill is a set of instructions for a specialized task, and a plugin packages skills, connectors, and subagents into one bundle that users obtain from their organization's private marketplace. An enterprise admin makes three separate decisions about how these items move around.

## Who may publish to the organization's library?

The org-level Publishing setting answers this. To find it, search Organization settings for "Publishing".

| If you want | Choose | Result |
|---|---|---|
| No user submissions | "Off" | Users can't submit skills or plugins. Owners can still add them directly. |
| Approval before release | "Requires review" | An owner, or anyone whose role has Libraries set to "Can manage", approves each submission under Requests. |
| No approval step | "Open" | Submissions can publish without review. |

Do not assume a starting value. An Enterprise organization in which no one has picked a setting runs on a default, and that default varies from one organization to another.

## Who may share?

Sharing has its own controls, located on the same page as Publishing. Skill sharing and Share with groups (off by default) are org-level switches. If your organization uses custom roles, they determine which people are able to share skills and plugins.

## Which teams see which plugins?

Marketplace controls settle this question. Admins curate which plugins appear, configure distribution policies, and pre-approve plugins. When availability should differ by team, group-level overrides control it, and these controls work with SCIM groups.